Five `stop_reason` values can appear when on-demand compaction on the Claude API (beta `compact-2026-09-04`, server-written summaries requested with `"compaction": {"type": "summarize"}`) returns a 200 without a `compaction` block:

- `max_tokens`: the summary was cut off.
- `model_context_window_exceeded`: the summarization prompt had no room.
- `end_turn`: the call produced no text.
- `refusal`.
- `tool_use`.

Each value belongs to the summarization call itself, and `content` is empty in all five cases.